**A 400 or 403 while validating a marketplace archive**

When a Claude Enterprise organization uploads a zipped plugin marketplace to the Claude API for checking, two HTTP statuses pair with error codes specific to that call. Status 403 goes with `sandbox_egress_restricted`, while status 400 goes with `unsupported_charset`. These are the only two endpoint-specific codes of Validate Plugin Marketplace Archive, called as `POST /v1/organizations/plugin_marketplaces/validate_archive`. A 400 can have other causes too: a file part without a filename, a second archive part, or an extra form field. The Plugins API excludes Claude Console organizations and those with HIPAA readiness enabled.